Marta leads a small research software group. Her students run several Claude Code sessions at once and keep a shared note listing which files each session is "allowed" to touch. The note is always out of date, and sessions still collide, because no instance knows what the others are doing.

Separate workspaces replace the note. The pattern for parallel Claude Code instances has three parts:

1. Each instance gets its own copy of the project.
2. It makes its changes there in isolation.
3. Those changes are merged back into the main project.

Since no two instances write to the same copy, they can't modify one file at the same moment. If two tasks changed the same code, that surfaces as a merge conflict when the work is combined. Git worktrees, which create full project copies in separate directories, provide these workspaces.